**Corrections in `/pdf-viewer:fill-form`**

`/pdf-viewer:fill-form`, the interactive form-filling command in Anthropic's PDF Viewer plugin, allows mistakes to be fixed in two ways. The user can work directly in the live viewer, editing, clearing or dragging fields. Alternatively, the user can ask Claude to call `fill_form` again with new values. `fill_form` is the action of the `interact` tool that writes values into a PDF's form fields.